Who the workload is and which audience the token targets are both settled by SPIFFE's own rules, not by the product that issues the token. The workload's SPIFFE ID goes in a claim that the JWT-SVID spec defines, and the audience is whatever the caller passes at fetch time, as the Workload API demands. On a JWT-SVID (a signed identity token) sent to Anthropic for Claude API federation, those claims are `sub` and `aud` respectively, and they are consistent across implementations.